Recent Claude Opus models are more conservative about reaching for tools. A developer using the Claude API can get a measurable lift in should-call rate (how often a tool is called when it ought to be) by spelling out the circumstances that warrant a call, for instance "Call this when the user asks about current prices or recent events". Such trigger conditions belong in the tool's `description`, next to the explanation of what the tool does.